**Q: New to Claude Cowork. Where do I hook it up to GitHub and Slack, and who decides what it can see?**

The feature you want is called connectors, and you set them up in Claude Cowork under **Customize → Connectors**. A connector lets Cowork work directly with one of your systems, which makes it more capable for tasks that depend on what is stored there. As for who decides, you do: you control the permissions and the access. To take one example, an engineering manager drafting performance reviews would connect GitHub so Cowork can pull merged PRs, and Slack so it can surface threads where a report unblocked a teammate. Linear can be added as an optional connector for that task.